**Before switching our TypeScript Claude Agent SDK project to Claude Opus 5, I want enforced ceilings on subagents and spend. Which settings do that, and is our pinned version fine?**

Three deterministic caps exist in Claude Code and the Claude Agent SDK. Two are environment variables, `CLAUDE_CODE_MAX_SUBAGENT_SPAWN_DEPTH` for depth and `CLAUDE_CODE_MAX_CONCURRENT_SUBAGENTS` for concurrency. The third is the SDK's spending option `max_budget_usd`, which you write as `maxBudgetUsd` in TypeScript. Your pin may be a problem: older Claude Code versions do not have these caps. Update Claude Code and any pinned SDK first, and only then point the harness at Claude Opus 5, which delegates to subagents more readily than prior models.